Researchers in a biotech lab's analysis channel have been asking Claude questions in Slack all month, yet the lab manager sees $0.00 beside that channel when she checks spending. The organization has a promotional credit.

The Claude Tag usage page at `claude.ai/admin-settings/usage/claude-tag` shows how much each channel has spent against its limit in the current billing period. Usage covered by a promotional credit isn't counted there and shows as $0.00, so the figure doesn't mean the channel was idle.

To see what the work would cost, she opens the **Spend by channel** table at `claude.ai/analytics/claude-tag`, which shows list-price spend including covered usage. When the chosen period falls within the current month, the table has a **Billed** column and a **List price** column, and covered usage appears as $0.00 in the first and at list price in the second. That page refreshes once a day.